Tuning effort up or down and seeing the same thinking each time means the wrong control is being turned, if the Claude API request uses extended thinking (thinking type `"enabled"`, deprecated, for earlier models). Thinking depth in that mode comes from the budget in this fragment:

```json
{
  "thinking": {"type": "enabled", "budget_tokens": 4096}
}
```

Effort still matters on Claude Opus 4.5, where it influences the entire response and operates alongside the budget. For the depth of the thinking itself, edit `budget_tokens`.